Clicking through the Console, a developer at a car-wash chain can't find anywhere to give his supply-ordering agent its saved notes. He is setting up a deployment whose tools run on the chain's own server, and he concludes that saved notes are impossible in this setup.

They are possible. In Claude Managed Agents, deployments that target a self-hosted environment follow the same rule as sessions: `memory_store` is the one resource type accepted, while `file` and `github_repository` are rejected with a 400. The gap is in the Console deployment form, which doesn't offer memory stores for these deployments. He attaches the store through the API or an SDK instead.

His server should run the Python, TypeScript or Go `EnvironmentWorker`, since the `ant` CLI worker doesn't mount stores. Self-hosted memory isn't available on Claude Platform on AWS or Claude Models on Google Cloud (Anthropic managed).